`MediaType` and `Type` are auto-set when a Go program builds a document block with `anthropic.NewDocumentBlock`, the Anthropic Go SDK's generic helper for sending PDFs and plain text to the Claude API. The caller can leave both out and supply just the content field of the source struct, which is `Data` or `URL` depending on the source.

```go
doc := anthropic.NewDocumentBlock(anthropic.PlainTextSourceParam{Data: "..."})
```